Analysts at an insurance company tell Keiko, their desktop administrator, that the model list takes about half a minute to appear when they launch Claude Desktop.

Claude Desktop on third-party (3P) discovers models by calling the LLM gateway's `/v1/models`. While discovery is on, the result depends on how the gateway fails. An error response makes the app fall back at once to the `inferenceModels` list. A gateway that accepts the call and then hangs holds up the model list at launch, for up to 30 seconds in Claude Desktop 19.56994.0 or later and up to 10 seconds in earlier versions.

Keiko's gateway is likely hanging. She can have it return an error, or avoid the call: every `inferenceModels` entry a full model ID, no bare alias such as `sonnet`, and `modelDiscoveryEnabled` not `true`.